# Decision Guide: What to Do With a Flow-Down Finding

Flow-down language is contract wording that binds a vendor's own suppliers to the commitments the vendor made to its customer. The `vendor-ai-review` skill in Anthropic's claude-for-legal repository (plugin `ai-governance-legal`) tells Claude how to proceed once it has searched a vendor AI contract for such wording.

**Is the language in the contract?**

- *Yes:* Quote it. Confirm that it reaches the specific term that was flagged. Then flag enforceability: can the customer enforce it, or can only the intermediate vendor?
- *No:* Draft a specific redline, which is a proposed edit. The skill's template does two things. It requires the Provider to ensure that third-party model providers, infrastructure providers or subprocessors carry obligations no less protective than the Agreement's, on Customer Data, AI training, data retention or confidentiality. It also makes the Provider responsible for any breach of the Agreement that those third parties cause.

**How severe is the gap?**

- 🔴 when the term is training-on-data or liability and nothing flows down.
- 🟡 when the term is less sensitive, or when flow-down is partial.

**Is the current agreement unfavorable, with a vendor that won't renegotiate mid-term?** The skill regards the renewal as a leverage point. Document the gaps now and tell procurement: "This renewal should not close without AI addendum addressing [list]."

**Do the terms fall outside the configured fallbacks?** The skill does not decide whether to accept them. It routes them per the escalation table in `~/.claude/plugins/config/claude-for-legal/ai-governance-legal/CLAUDE.md`.

**Does the issue belong elsewhere?** DPA provisions of the same agreement go to `/privacy-legal:dpa-review`, if that plugin is installed. Vendor security posture beyond what the agreement says is a security team function.